Hana, a developer experience lead at a fintech startup, has seen server tools and client tools from different makers disagree about login and settings. She asks who builds the server piece that would manage her team's Claude Code use, and whether it is a separate download.

Anthropic builds and ships the Claude apps gateway, introduced on June 29, 2026, inside the same `claude` binary that developers already install. Her team can run it in one stateless container on its own infrastructure.

Anthropic names three results of building the gateway and the client together. The `/login` flow is gateway-aware. The client applies managed settings, which administrators define once on the server, automatically at sign-in. Policy is enforced consistently on every request.